**I'm building an Inference hooks server purely to screen uploaded files. Can it ignore prompts completely?**

It can't. With Inference hooks in Claude Enterprise, even an AI security server dedicated to file checks (beta) has to return a verdict when it receives a prompt, for two reasons.

First, **Test connection** sends nothing but a test prompt; no file frame goes with it. Second, once the circuit breaker trips, the recovery checks also send only a prompt. A server that leaves that recovery prompt unanswered keeps the breaker tripped until you turn **Enforce verdicts** back on. Handle the prompt alongside your file rules and reply with an allow or deny verdict.